**Q: From what I can tell, the Brevo plugin has a dedicated tool for A/B test results, separate from the email campaign ones. Correct?**

Correct. In the Brevo plugin for Claude, A/B test results have their own tool, `campaign_analytics_get_ab_test_campaign_result`. The email campaign tools share a different prefix, and there are three of them: `email_campaign_management_get_email_campaigns`, `email_campaign_management_get_email_campaign` and `email_campaign_management_create_email_campaign`. The first two names differ only in the plural and singular ending. As for the create tool, the Claude marketplace listing says Claude drafts email campaigns that are saved to your Brevo account for review, and that Claude will never send or schedule email campaigns.